**Internal addresses a URL policy doesn't close off**

A URL policy in the beta browser toolset (Python and TypeScript SDKs) vets `navigate` URLs, yet the browser can still arrive at internal addresses through a redirect or a link Claude clicks. Three groups are reachable that way: loopback (`localhost`, `127.0.0.1`), link-local addresses such as the cloud metadata address `169.254.169.254`, and private network ranges. Egress rules on the container can block the link-local and private groups. Loopback is the exception, since rules enforced outside the container can't block it.